**Files in the unified Claude experience**

The new Claude experience removes the line between Claude Cowork and chat, so the file work that once belonged to Cowork can happen in any ordinary conversation. The experience is offered on Pro, Max, and Ultra plans on web, desktop, and mobile through a staged rollout, and on Team and Enterprise plans where Chat and Cowork unified is turned on.

When Claude produces a document, a spreadsheet, or a presentation, the file is displayed alongside the conversation that produced it. A person who asks for a slide deck finds the deck there and can download it or ask Claude to keep refining it.

Claude Desktop adds two locations that former Cowork users should be able to tell apart. The first is the folder that Cowork saved its work to. It still exists, and Settings lists it as Storage folder. The second is the set of folders that the user gave Cowork access to, which appear under Trusted folders. Someone hunting for work that Cowork saved earlier should look at Storage folder, while someone checking which folders they shared should read Trusted folders. Claude reaches local files only while Claude Desktop is open.

Two current limitations affect how material gets into and out of a conversation. On the output side, incognito chats are an exception to file creation. They still function in the new experience, yet Claude is unable to create files in them and is also unable to run code there. On the input side, Add from GitHub is not supported in the new experience, so that option can't be used to bring content into a conversation.